**I already call `client.messages.create` in Python. What changes if I want Claude to be able to edit files?**

Add a `tools` argument that holds the text editor tool. The rest of the call in the Anthropic Python SDK keeps its usual shape:

```python
import anthropic

client = anthropic.Anthropic()

response = client.messages.create(
    model="claude-opus-5-6",
    max_tokens=1024,
    tools=[
        {
            "type": "text_editor_20250728",
            "name": "str_replace_based_edit_tool",
            "max_characters": 10000,
        }
    ],
    messages=[
        {
            "role": "user",
            "content": "primes.py has a syntax error. Please fix it.",
        }
    ],
)

print(response)
```

The `messages` list carries the user's request about the file. You can omit `max_characters`, an optional truncation limit for viewing large files that requires `text_editor_20250728` or later. This call only starts the exchange, and your Python code must run the commands that come back.